**Tuning notes: when to compact and where to cut**

An application that uses keep-tail compaction on the Claude API (beta header `compact-2026-09-04`) summarizes older turns and resends recent ones verbatim. It has two decisions to make in its own code: the moment to compact and the position of the cut between summarized and kept messages.

**The moment.** After each reply, Anthropic's example Python program measures the conversation like this:

```python
conversation_tokens = response.usage.input_tokens + response.usage.output_tokens
```

The reply is included since it becomes part of the next request's input. The total is compared with a threshold, `COMPACT_AT_TOKENS`. The example sets it to 2000 only so that a short conversation triggers compaction; in production, choose a value near the input budget you actually have. Size alone is not sufficient. The conversation must also contain more turns than will be kept, or no older messages would remain to summarize.

**The size of the tail.** The example sets `KEEP_TURNS = 2` and defines a turn as a `user` message plus its assistant reply. Two such turns are four messages, so the history is divided four messages from the end, and the tail opens with a `user` message. Raising `KEEP_TURNS` preserves more exact wording, but kept turns reach Claude at full length, so the compaction frees less context.

**The constraint from tools.** In a conversation that uses tools, verify the computed position before using it. No tool call may be open at the cut, meaning that a call and its result have to land together in the older part or together in the tail. A compaction request whose final message is an `assistant` turn with an unanswered tool call is rejected by the API.